The On-Page Issues Table produced by the `/seo-audit` skill in Anthropic's marketing plugin has four columns: page, issue, severity and recommended fix. Severity takes one of four levels. Critical means directly hurting rankings or preventing indexation, High means significant impact on SEO (search engine optimization) performance, Medium means a best practice violation with moderate impact, and Low means a minor optimization opportunity.